**Two manifest fields that fix Kubernetes startup problems**

A new volume owned by root cannot be written by a container running as a non-root user, which shows up as permission denied under `/work`; the cure is `securityContext.fsGroup` set to that user's group. A namespace without read access to the registry, or a mistyped image name, produces `ErrImagePull` or `ImagePullBackOff`; the cure is verifying the image entry in `TOOLS.md` and adding `imagePullSecrets`. Each field goes into both the GPU job manifest and the workspace manifest. Both fixes appear in the troubleshooting table of Binder Gauntlet's cluster guide in anthropics/life-sciences.